**File uploads in `ant`: is there a separate verbose mode?**

*I assumed HTTP tracing was an agents feature, since that's where I first came across it. Now `ant files upload` is giving me trouble.*

You use the same flag. `--debug` is one of the global flags of `ant`, the Claude API command-line tool, so it belongs to no particular resource or endpoint and can be added to any command. That covers beta resources under the `beta:` prefix as well as commands outside it.

```bash
ant --debug files upload --file ./report.pdf
ant --debug models list
ant --debug beta:sessions:events list --session-id session_01...
```

Each of these prints the HTTP request and response, headers and body included, to stderr, and API keys are redacted.